The connect token, the setup token, and the TLS private keys of a Claude Enterprise MCP tunnel are secrets that the organization must secure with its own secrets-management controls. Timely replacement is a second duty, and it covers a slightly different set of items: the connect token, the server certificate, and the certificate authority (CA). The shared responsibility model assigns both tasks to the organization.